**When students leave at the end of term, what carries their deadlines over? And does anything else in the plugin use that deadline list?**

In the legal-clinic plugin (anthropics/claude-for-legal), `/semester-handoff` handles the carryover. It reads `deadlines.yaml`, the ledger maintained by the `/deadlines` skill, to find every active deadline on departing students' cases, and each handoff memo carries those deadlines forward. `/status` reads the same file for the case in question and includes its upcoming deadlines in the output. Deadlines also affect `/supervisor-review-queue`, but only if the clinic has formal review enabled; in that case, deadlines close to their cutoff are given priority in the queue.